**Q: So the user is off approving my app in Zoom's device flow. How does the device find out they said yes and get its tokens?**

It polls. Per the zoom-oauth skill in the partner-built Zoom plugin, the app repeatedly posts its device code to Zoom's token endpoint until the user authorizes. It waits the `interval` returned with the device code, 5 seconds, between attempts. The request uses the device code grant type and Basic client credentials:

```bash
POST https://zoom.us/oauth/token?grant_type=urn:ietf:params:oauth:grant-type:device_code&device_code={DEVICE_CODE}

Headers:
Authorization: Basic {Base64(ClientID:ClientSecret)}
```

After the user allows the app, the same call returns both an `access_token` and a `refresh_token`. At that point the app stores the tokens and the flow is done.